**Q: We're moving a workload to Claude Platform on AWS. Do the normal Claude API rate limits carry over, and can we keep using Fast mode?**

The rate limits carry over, but Fast mode does not. The standard Claude API rate limits, which cap how many requests an organization can make over a period of time, also apply to Claude Platform on AWS. Fast mode is not available on Claude Platform on AWS, so any part of your workload that depends on it needs a different plan there.

Billing and limit management also differ on that platform. Don't assume that your current procedures for paying and managing limits transfer unchanged. Check the rate limits and quotas guidance for Claude Platform on AWS before migrating.